**Q: I changed only the Modal secret for the quickstart app. I can skip `modal deploy`, can't I?**

You can. In the Modal demo of anthropics/claude-quickstarts, editing only the Modal secret, `self-hosted-sandboxes-secrets`, needs no redeploy, because secrets are read when a container starts. Code changes are different: editing either Python file, `modal_sandbox_webhook.py` or `sandbox_runner.py`, does need a redeploy. When you are iterating and want a clean slate, stop the app before you redeploy it:

```sh
modal app stop self-hosted-sandboxes
modal deploy modal_sandbox_webhook.py
```